**Q: How should I mark up examples in a Claude prompt? Just paste them in?**

Wrap them in XML tags, which are named labels in angle brackets that open and close around a piece of text. Using them to clearly structure examples is a best practice when prompting Claude. Put the example input inside a tag such as `<sample_input>` and the example answer inside a tag such as `<ideal_output>`.

For a prompt in which Claude labels tweets as "Positive" or "Negative", a tagged example looks like this:

```
<sample_input>
Oh yeah, I really needed a flight delay tonight! Excellent!
</sample_input>
<ideal_output>
Negative
</ideal_output>
```

Place a short introduction before the tags as well, for instance "Here is an example input with an ideal response".